A mobile developer, Zanele, complains that Claude Code in auto mode denied a harmless build command. Her administrator wonders whether the command looked dangerous.

The `classifier_verdict` attribute on the OpenTelemetry event `claude_code.tool_decision` (Claude Code v2.1.301 or later) helps answer that. It holds the verdict of the auto mode classifier, which approves or blocks calls, or the reason for a denial when no verdict came. Two values describe the second case.

`"no_verdict"` means the check ran but gave no usable verdict, so Claude Code denied the call. That denial doesn't mean the classifier found the call unsafe.

`"unavailable"` means the request to the classifier failed, for example on a rate limit, timeout or connection error, and the call was denied. With server-side classifier review, it also marks a call denied because the server returned no safety verdict.

The administrator should chart both values separately from `"block"`.